Henrik leads a team that reaches its models through Vertex. New hires keep asking which model to choose, so he maintains a wiki page of long model ids with friendly names beside them for people to copy.

Claude Code can hold that list itself. Version 2.1.243 (August 25, 2026) added the `modelPicker` setting, which curates the picker that the `/model` command opens. The setting takes an ordered, labeled list of models, and it accepts any id spelling, including Vertex and Bedrock ids. The list can either be appended to the built-in lineup or replace it. Henrik can move his wiki entries into `modelPicker` in the order he prefers, with his friendly names as labels, then decide whether developers see them after the built-in models or see only his list when they run `/model`.